**Analyzing a codebase read-only while keeping clarifying questions (Claude Agent SDK)**

An agent that should only read a codebase, yet check with the user when unsure of direction, needs two options in the Claude Agent SDK: a tool list with `Read`, `Glob`, `Grep` and `AskUserQuestion`, and a callback that receives the questions. In TypeScript they are `tools` and `canUseTool`:

```typescript
for await (const message of query({
  prompt: "Analyze this codebase",
  options: {
    tools: ["Read", "Glob", "Grep", "AskUserQuestion"],
    canUseTool: async (toolName, input) => {
      // Placeholder that approves every call; replace it with question handling
      return { behavior: "allow", updatedInput: input };
    }
  }
})) {
  console.log(message);
}
```

Python code sets `tools` and `can_use_tool` on `ClaudeAgentOptions` instead.